An operations engineer at a help-desk software company has several AWS accounts that call Claude on Amazon Bedrock. She needs to connect them to the company's Anthropic organization so requests can be attributed per customer, and she is unsure from which side to begin.

The connection is the account link required for user profiles, whose IDs attribute requests to end customers. Each AWS account that sends those IDs to Amazon Bedrock is linked to the organization that creates the profiles. The starting point depends on what the account needs:

- For an account that should have Enterprise Frontier Safeguards or zero data retention (ZDR), always start the link from AWS. The Anthropic account team explains how.
- For any other account, link it from the Verification Portal, then tell the account team which accounts were linked.

She should sort the accounts first, because she can't unlink one herself.